# Troubleshooting: browser or computer use in Claude Cowork isn't working from your phone or the web

**Situation.** You opened Claude Cowork on web or in Claude for iOS or Android, and the task depends on a browser or on your computer's screen. The session runs in the cloud, on Anthropic's servers, so you expected everything to work with the computer out of the picture.

**Check 1: Is the Claude Desktop app open?** Running in the cloud does not remove the dependency. For Claude to drive a browser during a task, the desktop app must be open on your computer. The browser built into Claude Desktop is offered to Cowork on web and mobile only while that app is online.

**Check 2: Did the session begin on desktop?** You can steer a browser task that started on desktop from web or mobile, but only as long as the desktop app stays open. Leave it running before you walk away.

**Check 3: Does the task need computer use?** Computer use means Claude clicks, types and navigates your screen directly. It also requires the desktop app to be open on that computer, even for a cloud session. Availability depends on the plan. Pro, Max and Ultra include it. On Team and Enterprise it is in beta and rolling out gradually; it doesn't work in tasks started with the "Cowork" option, and it works in the new Claude experience (chat and Cowork combined) once an owner turns it on.

**Check 4: Is Cowork available on this surface?** Web and mobile support Pro, Max, Ultra and Team (beta on Team), plus Enterprise when an owner enables it.